Cloud coverage for thinking titles, the status lines streamed through the Messages API while Claude thinks, is broad but in beta throughout. It includes the Claude API, Amazon Bedrock and its `bedrock-runtime` endpoint, Claude Platform on AWS, Claude Models on Google Cloud (both Anthropic managed and Google managed), and Microsoft Foundry. One caveat concerns `bedrock-runtime`, where Claude 4.6 and earlier models might return a 400 error for the `thinking-display-titles-2026-12-01` header. If that happens, omit the header and use another display value.